When auditing code that receives HTTP objects from the Anthropic client for an upgrade to `anthropic` Python SDK 1.x, search for two things: runtime `isinstance` tests and annotations that mention the old `httpx` classes `Response`, `Request`, `Headers` or `URL`. Plain attribute access on those objects needs no edit. Each match gets the equivalent class from the `httpx2` fork, for example `httpx2.Request` in an event hook.

```python
import httpx2

def log_request(request: httpx2.Request) -> None:  # was httpx.Request
    print(request)
```